`cosign verify-attestation --type slsaprovenance1` runs only after `cosign verify` succeeds in the loop that checks a Claude Enterprise MCP tunnel release. With cosign 3 or later, the loop covers the Helm chart and both images by digest, passes the same identity and issuer flags to both commands, prints `Verified` on success, and exits on a failure.

```bash
(
  set -- \
    --certificate-identity-regexp '^https://github\.com/anthropics/(mcp-gateway|tunnel)/\.github/workflows/publish\.yml@refs/heads/main$' \
    --certificate-oidc-issuer https://token.actions.githubusercontent.com
  for REF in \
    us-docker.pkg.dev/anthropic-public-registry/charts/tunnel@<chart-digest> \
    us-docker.pkg.dev/anthropic-public-registry/images/tunnel-gateway@<gateway-digest> \
    us-docker.pkg.dev/anthropic-public-registry/images/tunnel-client@<client-digest>
  do
    cosign verify "$@" "$REF" > /dev/null &&
      cosign verify-attestation --type slsaprovenance1 "$@" "$REF" > /dev/null &&
      echo "Verified $REF" || exit 1
  done
)
```